Ingrid, a freelance programmer, has to add chat, recording and transcription to a client's Zoom app on Linux. She would rather learn one approach that carries over than study each feature from scratch.

The Zoom plugin's video-sdk/linux skill, part of Anthropic's knowledge-work-plugins repository, describes a universal 3-step architecture pattern for implementing any Zoom Video SDK feature, summarized as Singleton → Delegate → Subscribe:

1. Get the singleton, which may be the SDK, a helper, the session or the users.
2. Implement the delegate, which holds the event callbacks.
3. Subscribe and use.

According to the skill, a developer who understands this formula can implement any feature, and it labels `concepts/sdk-architecture-pattern.md` the master document. For each of her three features, Ingrid starts with that pattern, uses the singleton hierarchy guide to navigate to the feature, and looks up method signatures in the API reference.